`evaluated_permission` (the outcome: `"allow"`, `"ask"`, or `"deny"`) and `evaluation` (an object naming the policy that produced it) are not exclusive to the `auto` policy in Claude Managed Agents (beta). They record the permission check under `always_allow` and `always_ask` as well, and they appear on three event types: `agent.tool_use`, `agent.mcp_tool_use`, and `agent.custom_tool_use`. Amazon Bedrock makes one exception. There, an `agent.custom_tool_use` event includes `evaluated_permission` only if one of the agent's custom tools sets a `permission_policy`.